**Confirming the MCP Inspector sends no events requests on legacy**

A reading of `legacyRequests: 0` shows that the MCP Inspector made no `events/*` call over a legacy-era connection (MCP before revision 2026-07-28). The value comes from the `get_event_stats` tool of a legacy test server that advertises the modern-only Events extension, which is non-conformant. Start it from the built Inspector repo root with `events-legacy-http.json`:

```bash
node test-servers/build/server-composable.js --config test-servers/configs/events-legacy-http.json
```

To see Events working on the modern era instead, use `test-servers/configs/events-modern-http.json`.